**Q: Our repo is tiny, so a full Claude Security scheduled scan should be quick and cheap, shouldn't it?**

Don't count on it. According to the Claude Security plugin's CI guide, a whole-repository scan in GitHub Actions can take hours and cost much more than a pull request review, even on a small repository. It can also outrun the job's time limit, and then it leaves no report. The model matters too: the guide says Fable, the default model, costs several times as much as Opus for this scan, which is why its sample workflow sets `model: opus`. Check the time and cost of the first run. To reduce both, lower `scan_effort` or change `model`.